**Every Claude Tag endpoint gives me 404**

*Even `GET /bundles` returns 404, with no error code. Wrong URL?*

Check your headers before blaming the URL. The Claude Tag API is in beta for organizations on a Claude Enterprise plan, and all of its endpoints answer `404` when the request lacks the `anthropic-beta` header. A request that lists bundles (the sets of credentials and domain entries you attach to Slack channels) looks like this:

```bash
curl \
  "https://api.anthropic.com/v1/organizations/claude_tag/bundles" \
  -H "x-api-key: $ANTHROPIC_API_KEY" \
  -H "anthropic-version: 2026-10-21" \
  -H "anthropic-beta: experimental-claude-tag-2026-10-21"
```

The other thing to verify for a `404` with nothing in `error.details.error_code` is the IDs in the request. If the header is present, confirm that values such as the bundle ID or credential ID are correct.